**Q: Our worker pool runs Claude's tool calls in whatever order threads free up. When the batch is done, how do the outputs go back to the Claude API?**

They go back together in the next user message. When one assistant turn contains several `tool_use` blocks (Claude's requests to run tools), your reply holds one `tool_result` block for each of them, and each result names its call through `tool_use_id`. How you executed the calls has no effect on this shape: concurrent, sequential and mixed runs all end in the same single message. In Python, using the block shape the Claude API expects:

```python
messages.extend(
    [
        {"role": "assistant", "content": response.content},
        {"role": "user", "content": tool_results},
    ]
)
```

Here `tool_results` is a list of `{"type": "tool_result", "tool_use_id": ..., "content": ...}` entries, one per call.